Alongside virtual servers and storage, a regional hosting provider resells Claude API access, and some of its clients would rather have the usage charged to their own Claude organizations. The provider's developer copies Anthropic's sample for creating a client record and is about to ship it unchanged.

Linked billing, in beta on Claude Platform, fits this goal: a client approves the provider's OAuth app, which connects the client's organization to one of the provider's user profiles, and billed requests name that profile. The sample needs one addition first. Anthropic's samples leave `access_type` out, and leaving it out creates an `application` profile. An organization that resells API access must also send this field when it creates the customer's profile:

```json
"access_type": "passthrough"
```

The value belongs in the request that creates the user profile, so the provider adds it to that step of client onboarding.